At two in the morning, an on-call engineer at a game studio cuts off a build runner that was making unexpected requests to Claude. The runner can no longer get new credentials, yet its requests still succeed a few minutes later, and he wonders whether the cutoff failed.

It did not fail. He archived the runner's federation rule, the rule that exchanges an external OIDC identity for an OAuth access token, with the Claude API's beta Archive Federation Rule endpoint (`POST /v1/organizations/federation_rules/{federation_rule_id}/archive`, which needs an `org:admin` OAuth token). Archiving stops token exchange through that rule immediately, so no new tokens are minted by it. Tokens minted before the archive remain valid until they expire. The runner is still using one of those earlier tokens, and that token keeps working until its expiry.